**What an empty marketplace allowlist looks like in Claude Code**

An administrator can set `strictKnownMarketplaces`, the managed allowlist of plugin marketplace sources, with no entries in it. A user who then tries to add a marketplace (a plugin catalog) is told that the source is blocked by enterprise policy. The part of the message that identifies the empty allowlist as the cause is the line `No external marketplaces are allowed.`